Kwame works on a homework-help service and has saved many half-finished student chats, each ending in a follow-up question. He wants Claude to answer them all in one overnight run, but a follow-up makes little sense without what came before it.

A request in the Message Batches API, which runs Messages requests asynchronously in bulk, can carry a whole conversation. He lists the earlier turns in the `messages` array of `params`, marking each with the `user` or `assistant` role. The Claude Cookbook example (October 8, 2024) sends a user question, an assistant reply and a follow-up question as one request:

```python
request = {
    "custom_id": "multi-turn",
    "params": {
        "model": "claude-sonnet-5-5",
        "max_tokens": 1024,
        "messages": [
            {"role": "user", "content": "What is DNA?"},
            {"role": "assistant", "content": "DNA is like a blueprint for living things..."},
            {"role": "user", "content": "How is DNA copied?"},
        ],
    },
}
```

Each saved chat becomes one entry in the list passed to `client.beta.messages.batches.create(requests=batch_requests)` in the Anthropic Python SDK.